Farah is building a quiz checker that sends multiple-choice questions to Claude through the API. She wants the shortest possible reply, but sentences of explanation keep arriving, and her script trims them off afterwards.

The `max_tokens` parameter of the Claude API request handles the length directly. Setting it to 1 in the request body limits Claude's response to a single token, the unit in which the parameter measures output:

```json
"max_tokens": 1
```

With that value in place, the response ends after one token, so Farah has no trailing explanation to cut. The technique appears in the evaluation questions of the Claude Cookbook guide "Retrieval augmented generation", published July 2, 2024, which used the Claude documentation of that time as its knowledge base.